One person can properly review only so many streams of work, and that review capacity is the practical upper bound on how many Claude Code instances to run at once. As long as review keeps pace, another instance can be added; when it falls behind, the engineer should hold off. For someone beginning to use parallel sessions in Claude Code, two or three is a reasonable number.